**Coordinates and bounding boxes in Claude vision**

Coordinate output from Claude vision covers bounding boxes, points and pixel coordinates. Claude models, including Claude Opus 5.6, return absolute pixel coordinates, and those values are relative to the image as processed after any resizing. To line them up with the original file, a developer either pre-resizes the image before sending it to the Claude API or rescales the returned coordinates. Localization results are approximate, so they should be verified before an application relies on them.